Hoping to avoid duplicate code, a developer on an orchestra rehearsal planner wrote one Go helper that builds a Slack login and tried to call it both when first saving the login and when replacing its tokens. It fits the first use only.

The Go SDK for Claude Managed Agents gives each operation on an MCP OAuth vault credential its own set of types, so the planner needs two builders.

Creating, through `client.Beta.Vaults.Credentials.New`, uses `BetaVaultCredentialNewParamsAuthUnion`, `BetaManagedAgentsMCPOAuthCreateParams` and `BetaManagedAgentsMCPOAuthRefreshParams`. Tokens are plain strings, as in `AccessToken: "xoxp-..."` and `RefreshToken: "xoxe-1-..."`.

Updating, through `client.Beta.Vaults.Credentials.Update`, uses `BetaVaultCredentialUpdateParamsAuthUnion`, `BetaManagedAgentsMCPOAuthUpdateParams` and `BetaManagedAgentsMCPOAuthRefreshUpdateParams`. Tokens are wrapped, as in `AccessToken: anthropic.String("xoxp-new-...")` and `RefreshToken: anthropic.String("xoxe-1-new-...")`. Both unions name the variant `OfMCPOAuth`, which makes the two shapes look alike at first glance.